**If Fable 5.2 refuses, do I write the retry loop myself?**

*We're designing error handling around `claude-fable-5-2`. What happens by default on a policy decline, and does rerouting to another model cost me a second request in my code?*

With nothing configured, a refused request to Claude Fable 5.2 simply stops, because refusal fallbacks are opt-in. A fallback is a second model that you name in advance. Once server-side fallbacks are configured, the fallback model re-serves a policy decline inside the same call, so your code doesn't issue a follow-up request.

Including fallbacks by default in `claude-fable-5-2` code is the recommended practice. The server-side form is a beta, documented only for the Claude API and Claude Models on Google Cloud (Anthropic managed). On other platforms, the Go SDK offers client-side middleware instead.